Moving a Workload Identity Federation (WIF) admin task between a Python script and a shell on Claude Platform means translating one name per resource type. For the non-human identities that federated tokens act as, Python uses `client.organization.service_accounts` and the `ant` CLI uses `ant organization:service-accounts`. Registered OIDC identity providers are reached through `client.organization.federation.issuers` or `ant organization:federation:issuers`. Rules that bind an issuer to a service account are reached through `client.organization.federation.rules` or `ant organization:federation:rules`. Only issuers and rules are nested under `federation`.